**The three reminder-system tools**

`get_current_datetime`, `add_duration_to_datetime` and `set_reminder` are the three Python tools that make up the reminder system in the Claude Academy course on Claude with Google Cloud's Vertex AI. The course gives a reason for each one. `get_current_datetime` is there because Claude needs to know the current date and time. `add_duration_to_datetime` is included on the grounds that Claude isn't perfect at date-time addition. `set_reminder` meets the need for a way to set a reminder.